**`ALL_PROXY` and organization requests in Claude Code**

`ALL_PROXY` on its own stopped applying to organization settings and policy requests in Claude Code 2.1.323. Where a proxy is set only by that variable, these requests no longer go through it. Users whose network needs a proxy for organization settings and policy requests must set `HTTPS_PROXY`.